A federation issuer in discovery mode is how GitHub Actions gets registered with Anthropic for Workload Identity Federation, which lets workflows authenticate to the Claude API with short-lived tokens:

```json
{
  "name": "github-actions",
  "issuer_url": "https://token.actions.githubusercontent.com",
  "jwks": { "type": "discovery" }
}
```

Discovery mode fits because GitHub publishes its OIDC discovery document and its JWKS (JSON Web Key Set) publicly. With the issuer registered this way, Anthropic refreshes the signing keys automatically when GitHub rotates them.